**I have a checklist for what a good migration guide must contain. Which Claude Managed Agents feature holds an agent to a list like that?**

Use an outcome. An outcome is a target result for a session, paired with a rubric. In your case the target is the finished migration guide, and your checklist is the material for the rubric.

The checking is done by a separate grader, not by the agent that writes the guide. That grader compares the agent's work with the rubric, and the checking continues until the target is met.